Sofía, a DevOps engineer, compared April's cloud costs with March's and got hundreds of rows, nearly all slightly up or down. March had also been unusually quiet, so ordinary services looked alarming.

Two choices in the prompt fix this when running a cost anomaly analysis in Claude Cowork. The first is the comparison baseline, meaning the period that counts as normal. A single month is noise, while three months gives a real baseline. The second is the threshold, the size of increase that earns a flag. A cutoff like "more than 20% over" reduces a wall of numbers to a short list worth reading.

Sofía states both in her request to Claude:

```
Compare this month's AWS costs to the trailing three-month average by service and tag:team. Flag any line more than 20% over trend
```